The initiating-coverage skill in anthropics/financial-services tells Claude to always verify prerequisites before starting any of its five tasks for an equity research initiation report. The check carries a specific prohibition for Tasks 3-5, which are valuation analysis, chart generation and report assembly. Those three depend on earlier tasks, and the skill's rule reads, "Never execute Tasks 3-5 without verifying required inputs exist".